**Setting the API key on Windows**

In PowerShell, a developer at an accounting-software firm saves her Claude API key, immediately tries an `ant` CLI command for an invoice-labelling experiment, and finds that the key isn't picked up. She suspects a bad key and considers creating another.

The key may be fine. On Windows, this command stores it in the `ANTHROPIC_API_KEY` environment variable, which the CLI reads:

```powershell
setx ANTHROPIC_API_KEY "sk-ant-api03-..."
```

The change takes effect in a new terminal, and she was still typing in the window where she ran `setx`. She opens a fresh terminal and runs `ant auth status`, which prints the credential source that the CLI selected. The `(active)` marker shows whether the API key environment variable won. That command reports status only and isn't a health check. If she ever does need another key, the Claude Console issues them at https://platform.claude.com/keys/api-keys.